A used-car dealership has a driver class that lets Claude operate its inventory program, with methods for clicking, typing and key presses. For a trade-show demo, the developer wants Claude only to click around, so he deletes the approval function. The object now fails to construct.

This is a rule of the computer toolset, which is in beta in the Claude Python and TypeScript SDKs. When a driver implements `type`, `key`, or `hold_key`, the constructor demands a `confirm` callable, the function that approves or refuses each call. Leaving it out raises a configuration error. The one exception suits the demo: if `configs` turns those keyboard tools off, no `confirm` is required.

He can restore `confirm` or switch the keyboard tools off. With no `confirm`, the SDK runs every call Claude makes, clicks included.